Vouch is a plugin listed in the Claude plugin marketplace at claude.com/marketplace/plugins/vouch. Its listing carries the three-word tagline "Stage. Verify. Promote." The developer tier shown for Vouch is Verified, a label given to plugins that come from developers whose identity Anthropic has verified.